After prototyping a field-service dispatch agent against the Claude API, a developer learns that production will run through a cloud provider, with AWS and Google Cloud both under consideration. The prototype stores each technician's ticketing login on the platform, and he fears having to build his own secret store after the move.

Those logins are in vaults, the Claude Managed Agents feature that registers an end user's third-party credentials once so that sessions can reference them by ID. Vaults are available through Managed Agents on three platforms:

- Claude API
- Claude Platform on AWS
- Claude Models on Google Cloud (Anthropic managed)

The status is beta on all three, for all models, and the required beta header is `managed-agents-2026-04-01`. The vault-based design remains an option on either of the two cloud offerings named above.